**`distinct_skills_used_count` after the session change**

`distinct_skills_used_count` is a List User Activity field in the Claude Enterprise Analytics API. For chats reached by the November 20, 2026 session change, the API did not get the names of some skills that Anthropic did not make, such as an organization's own, so the field could leave them out. Added up across the `chat` and `sessions` objects of `chat_cowork_unified_metrics`, it could be lower. Under the same rule, skill and plugin use counted in `sessions`, even on a day with no session.